`review-pr-ci` in anthropics/claude-cookbooks posts its finished review to GitHub with a single `gh pr review` call. The command file gives this form:

```
gh pr review $ARGUMENTS --body "YOUR_REVIEW_BODY" --approve|--request-changes|--comment
```

Here `$ARGUMENTS` is the pull request number and `YOUR_REVIEW_BODY` is a placeholder for the review text. The vertical bars mark alternatives, so one of `--approve`, `--request-changes` or `--comment` is used.